# Post-incident review: three faults in a tool-using agent's compaction step

A Python agent on `claude-opus-5-6` used on-demand compaction, the Claude API beta in which a request carrying `compaction={"type": "summarize"}` returns a signed `compaction` block (a summary) in place of a reply. The review found three faults.

**Fault 1: compacting in the middle of a tool call.** The agent sometimes asked for a summary when its last `assistant` turn ended in a tool call. The API rejects such a request. The agent now sends that turn's tool results before it compacts.

**Fault 2: a slimmed-down request.** The compaction step dropped the tool definitions and used a shorter system prompt. Both have to match the rest of the conversation. On a model with preserved thinking, a mismatch invalidates the thinking in whichever turns the application keeps. The step now passes the same system prompt and tools as ordinary turns.

**Fault 3: an altered block.** Follow-up calls went through `client.messages`, with blocks serialized by a plain `model_dump()`. That method adds `citations: null` and `text: null` to the `compaction` block, and the API rejects the result. Code that serializes blocks itself needs `to_dict()` or `model_dump(exclude_none=True)`. The team switched to `client.beta.messages`:

```python
if summary.stop_reason == "compaction":
    history = [{"role": "assistant", "content": summary.content}]

history.append({"role": "user", "content": question})
response = client.beta.messages.create(
    model="claude-opus-5-6",
    max_tokens=8192,
    system=SYSTEM,
    betas=["compact-2026-09-04"],
    messages=history,
)
```

The snippet omits tools for brevity. Here `summary` is the compaction response, and its message takes the place of every message sent for summarization. The block stays exactly as returned, `signature` included. Each later request has one such block, in first position, along with the `compact-2026-09-04` beta header.